**One case in my Claude app's eval has failed five rounds in a row. I keep adding prompt instructions and nothing moves. What am I missing?**

Look at the grader, the component that scores each case. When a case fails every round, suspect the grading before you grind more prompt content at it, because the failure may be in how the output is judged. Audit the grader and re-grade before accepting persistent failures as real. Grading problems can be big enough to change your conclusions: in one measured case, re-grading shrank a claimed +9-point win to +3. If the audit shows the grader is sound, you can return to prompt edits knowing the failure is genuine.